# Troubleshooting identity provider sign-in for a Claude Desktop bootstrap server

These entries cover `bootstrapOidc` (since Claude Desktop 1.10628.0), the key that describes the OpenID Connect provider used to sign in before the app fetches configuration from an organization's bootstrap server.

**The app uses a device-code sign-in although the MDM profile describes your provider.** Look at how the key is written. Individual entries such as `bootstrapOidc.clientId` have no effect, and Claude Desktop falls back to the device code without any warning. Rewrite `bootstrapOidc` in the profile as a single JSON string.

**The app rejects the sign-in callback because of its referrer.** The authorization URL's host is accepted as the referrer, and other hosts need to be listed. The app log names the host that was rejected. Add it to `additionalRedirectReferrerHosts`, which holds hostnames separated by spaces.

**The provider shows `AADSTS900144` (Entra) or `invalid_request: scope`.** `scopes` is empty, and it is required. Fill it with a space-separated list, and confirm that the audience of the issued token is the one your bootstrap server validates.

**The redirect URI registered at the provider names a different host from the app's.** `redirectHost` takes one of two values, `127.0.0.1` or `localhost`. Choose `localhost` only when the registered redirect URI specifies it.

**You are unsure whether `issuer` is written correctly.** The value is the discovery URL minus its `/.well-known/openid-configuration` ending. For `https://idp.example.com/.well-known/openid-configuration`, start from `https://idp.example.com`. Compare it with the `issuer` field inside the discovery document, and add a trailing slash if that field has one.